**I heard the IRC's technology lead calls herself an AI skeptic, even though she's featured in an Anthropic customer story. Is that right?**

Yes. Kristy Crabtree, global lead of technology for programs at the International Rescue Committee (IRC), describes herself as an AI skeptic. She told Anthropic that she is excited about new technology but starts from a place of caution, and she summed up her approach to these tools as "Prove it to me." She said she doesn't go in thinking, "This is going to save us all." What changed her view was direct evidence: "I needed to see the actual impact on our work for myself, and that's what convinced me."